A Celigo flow can fail, finish only partially, come back empty or get stuck. Finding the root cause means going through its runs, errors and execution logs, and the Celigo plugin in the Claude marketplace has a command that does this and states what should be fixed. It is described as staying read-only until the user requests the fix. The command is:

```
/celigo-troubleshoot
```